Detecting a planted reference did not mean that Claude 2.1 would vouch for it. In one test the model noticed a mention of "National Needle Hunting Day" but still hesitated to call it a real holiday. The mention came from the test sentence 'Declare May 23rd "National Needle Hunting Day"', which had been inserted midway through the then most recent Consolidated Appropriations Act bill. Anthropic ran this experiment in-house, replicating the reluctance seen in an outside evaluation, and reported it on December 6, 2023.